**Claude Code Base Action: unit and integration tests**

Claude Code Base Action, which runs Claude Code in GitHub Actions workflows, has two kinds of local tests. Unit tests run with the first command below and integration tests with the second:

```bash
bun test
./test-local.sh
```

The `./test-local.sh` script runs the GitHub Action workflow locally using Docker. If the `act` tool is not present, the script installs it, a step that requires Homebrew on macOS. The script also requires the `ANTHROPIC_API_KEY` environment variable to be set.